`container` is an optional body parameter of the Claude Messages API that identifies a container for reuse across requests. It takes two forms. One is a plain string. The other is an object with two optional fields: `id`, the container id, and `skills`, an array listing skills to load in the container, with a maximum of 20 items. This request-body fragment shows the object form with placeholder values:

```json
{
  "container": {
    "id": "YOUR_CONTAINER_ID",
    "skills": [{"type": "custom", "skill_id": "YOUR_SKILL_ID"}]
  }
}
```